A LinkedIn post written in the style of an Instagram caption gives away that it was pasted from another channel. The underlying rule is that three elements should change with each placement (how long the caption is, how many hashtags it has, and its register) while three stay the same (the photo, the brand treatment and the core claim). This guidance on reusing content across channels comes from the social-content-engine skill in Anthropic's Small Business plugin.